Priya maintains a Claude Code plugin for her backend team and needs three helpers: one that writes missing tests, one that documents endpoints, and one that checks code before commits. She would rather not word each trigger from scratch.

The agent triggering guide (`triggering-examples.md`) in the agent-development skill of the plugin-dev plugin, in the anthropics/claude-plugins-official repository, has a template library that includes test generation, documentation and validation agents. Each template has two parts. The `description:` frontmatter field, which the harness uses to decide when to dispatch, opens with "Use this agent when you need to...", lists "Typical triggers" and points to the body. A "When to invoke" section in the body then gives prose bullets. The validation template's field reads:

```yaml
description: Use this agent when you need to validate code before commit or merge. Typical triggers include the user signaling readiness to commit, and an explicit validation request. See "When to invoke" in the agent body.
```